**Q: Once an MCP task finishes, its output is gone from the server, right? I wasn't going to think about retention for sensitive operations.**

It can stay longer. SEP-1686, the Tasks proposal for the Model Context Protocol (created 2025-10-20), warns that task results may persist longer than the original request's execution time. For sensitive operations, requestors (the side sending the request) should carefully consider the security implications of extended retention. They may want to retrieve results promptly and request shorter `keepAlive` durations.

`keepAlive` is the requested time in milliseconds to retain results after completion, set in the request's `_meta`:

```json
{
  "modelcontextprotocol.io/task": {
    "taskId": "786512e2-9e0d-44bd-8f29-789f320fe840",
    "keepAlive": 60000
  }
}
```

SEP-1686 records the experimental tasks feature of the `2025-11-25` specification, without later changes.